**Q: Does adding a task ID or keepAlive change what my MCP tool actually does?**

Not in the design of SEP-1686 (Tasks), the MCP proposal created 2025-10-20. A `tools/call` request performs the same operation whether or not it includes task metadata. The task ID, which identifies the task for later queries, and `keepAlive`, the retention duration in milliseconds, affect only how the result is retrieved and how long it is retained. The metadata just provides an alternative way to reach the result.

Retention has one consequence that the proposal warns about: task results may persist longer than the original request took to execute, so for sensitive operations a requestor may want to retrieve results promptly and request a shorter `keepAlive`. SEP-1686 is a historical record of the experimental tasks feature in the `2025-11-25` specification.